Seeing "Close without saving?" while delegating smart reports in Claude Enterprise points to one of two causes. Either a person was added but still has no group, department, or cost center assigned, or their most recent change failed to save. Adding a name alone stores nothing. Once a scope is picked, the Manage access screen records each edit immediately and confirms it with the word "Saved".